Theo is a student who uses Claude Code for coursework and has a habit of tapping Enter several times. Once, while describing a glitch, he sent a half-written report by accident and a GitHub page opened in his browser. Since then he has drafted reports in a text editor first.

The command for reporting problems is `/bug`, and it became safer for this habit. Claude Code 2.1.328 (November 19, 2026) changed `/bug` to ask Yes or No before sending, so repeated Enters no longer send a report or open GitHub.

Theo confirms his version with `claude --version`. On 2.1.328 or later, he types `/bug`, writes the report there, and answers the Yes or No question: Yes when the report is ready, No to keep it from being sent.